The buyer at a job shop is away for two days, three plating bids are in, and the owner wants to finish costing a job tonight with the one that looks best. Can that price be used when nobody has formally picked a supplier?

It can, with a label. The `supplier-quote-request` skill in Claude for Manufacturing says that a bid with no selection record is not a sourced line. A selection record is written only when the buyer states a decision after seeing the comparison, so a recommended bid does not qualify. If the estimator wants the bid used before the buyer decides, it is cited as "a supplier quote, not awarded". Once the buyer names a supplier and the record exists, an event triggered by a quote sends the awarded bid to the `quote-build` skill as a sourced outside-processing line.